Students at Fatima's coding bootcamp see nothing at all when their entry to a live lecture fails. She wants the page to tell them when they mistyped the password and to log other failures for her.

Her page uses Client View in the Zoom Meeting SDK for Web. The Zoom plugin's error reference, in Anthropic's knowledge-work-plugins repository, handles failures in the `error` callback passed to `ZoomMtg.join`, switching on the numeric `err.errorCode`:

```javascript
ZoomMtg.join({
  // ... options
  success: (res) => {
    console.log('Joined successfully');
  },
  error: (err) => {
    switch (err.errorCode) {
      case 3004:
        alert('Incorrect meeting password');
        break;
      case 3712:
        console.error('Signature invalid - check SDK secret');
        break;
      case 4012:
        console.error('OBF token required for external meetings');
        break;
      default:
        console.error(`Error ${err.errorCode}: ${err.errorMessage}`);
    }
  }
});
```

Code 3004 is a wrong password, 3712 an invalid signature, and 4012 a missing OBF token for an external meeting. Any other failure falls to the default branch, which prints the code with `err.errorMessage`.